Teams moving from Messages API streaming to Claude Managed Agents often already own code that stitches text fragments together. That accumulator does not carry over unchanged to live previews, the Managed Agents events that expose assistant text during generation, because the two wire formats differ. A handler that branches on `content_block_delta` is looking for the Messages API name. On a Managed Agents stream, the `delta` object inside each `event_delta` event has the type `content_delta`.